**A connect token showed up in a screenshot. The tunnel is a research preview MCP tunnel in Claude Enterprise with the banner "Use connect tokens for this tunnel". The Beta token, API keys, hosts and accounts all seem fine. What applies?**

This falls under the "anything else" case, which covers exposures other than the **Beta token**, a Tunnels API key, a cluster, a host or an Owner's account. It works the same way when the page shows a Beta token instead of that banner.

First check whether a compromise case applies, and if one does, follow the procedure for a compromised MCP tunnel. If none does, use the standard leaked-token steps: an Owner revokes the token under **Connect tokens**, you check the certificates and tokens, and you deploy new connect tokens. Clusters or hosts using the revoked token disconnect until they get a new one.